**Finding the query Claude searched for**

When Claude runs a search with its built-in web search tool on Google Cloud's Vertex AI, a developer may want to see precisely which words were searched. The exact query is shown in the response's `ServerToolUseBlock`. If the goal is instead to read Claude's account of what it is doing, that explanation is carried by a `TextBlock`. Both are blocks, meaning typed pieces of the response, so an application can pick out the query and the explanation separately.